**I'm new here and confused. I tagged Claude in a company-wide Slack channel and it said the channel is "shared among several Claude workspaces." What does that mean?**

The channel spans more than one workspace in your Slack Enterprise Grid, and those workspaces are connected to different Claude organizations. In that situation Claude Tag doesn't answer, and you see "This channel is shared among several Claude workspaces, so Claude cannot respond here" instead.

Claude can answer in a cross-workspace Grid channel only when every workspace in it belongs to one Claude organization and an admin hasn't turned it off for such channels. Ask your question in an internal channel that belongs to a single workspace, or in a DM.